# Troubleshooting: A Feature or the Account Itself Is Unavailable in Claude for Work

**Applies to:** Claude for Work accounts, meaning accounts associated with an organization's Team plan or Enterprise plan.

## Symptom 1: A Claude feature you expected is missing

On Team and Enterprise plans, your organization decides which Claude services and features you can reach from your Claude for Work account. It may choose to limit certain functionality. A missing feature can therefore be the result of a deliberate choice by your organization.

*What to do:* Consider that possibility before assuming that something is broken. The Primary Owner, the person your organization has designated to manage Work accounts, is the contact for guidance on how your organization uses its plan.

## Symptom 2: You no longer have access to the account

A Primary Owner is able to remove a member's access to the Claude for Work plan account if necessary. If your access has ended, removal by the Primary Owner is one possible explanation.

*What to do:* Ask the Primary Owner whether your access was removed.

## Symptom 3: The feature works, but you are unsure whether you should use it for a task

Having a feature available doesn't tell you what your organization's rules say about it. An organization may keep its own internal policies on usage of its Claude for Work plan.

*What to do:* Refer the question to the Primary Owner, who can give guidance on any such policies.